**Access to Claude for Life Sciences**

Claude for Life Sciences, the set of specialized features and tools that Claude offers to life sciences researchers and organizations, is reached differently by individuals and by teams. An individual can use it from a Claude Pro, Claude Max or Claude Ultra account. A team gets access through Claude for Work. Questions about Claude for Life Sciences for an enterprise are directed to Anthropic's Sales team.